**Which buckets does Anthropic sort Claude's work into for the car insurance support chatbot? I'd like a starting template.**

There are four task groups:

1. **Greeting and general guidance:** Claude greets the customer warmly, starts the conversation, and gives general information about the company and the interaction.
2. **Product information:** Claude explains electric vehicle coverage, answers questions about unique electric vehicle insurance needs, handles follow-ups about the quote or insurance details, and offers links to sources when appropriate.
3. **Conversation management:** Claude stays on car insurance and redirects off-topic questions.
4. **Quote generation:** Claude asks eligibility questions, adapts them to the responses, submits the information to the quote generation API, and presents the quote.